**Q: Does payroll-prep check anything beyond individual timesheets?**

The payroll-prep skill in Anthropic's Small Business plugin runs three cross-checks in addition to its punch, hours and pay setup checks. The first works at the level of the whole payroll run: it fires when gross pay moves more than 10% from the prior period, and the flag names what drove the change. The second applies when the business tracks labor to jobs, and it fires when labor hours do not reconcile to job hours. The third fires when a job has labor charged to it but no active work order. All three raise a flag to the owner and correct nothing.